Before writing a parser for raw network chunks, a coworking space's developer stops to ask whether it is needed. The goal is modest: print what happens while an agent sorts meeting-room bookings, then clean up.

No parser is required with the Claude Managed Agents PHP SDK. The object returned by `streamStream()`, the method that opens a session's live event stream, goes straight into `foreach`. Each iteration yields one event, identified by its `$event->type` string. Once the loop has broken, `$stream->close()` releases the stream.

```php
$stream = $client->beta->sessions->events->streamStream(
    $session->id,
    requestOptions: ['transporter' => new GuzzleHttp\Client(['stream' => true])],
);

// send the user.message here

foreach ($stream as $event) {
    echo "{$event->type}\n";
    if ($event->type === 'session.status_idle' && $event->stopReason->type !== 'requires_action') {
        break;
    }
    if ($event->type === 'session.status_terminated') {
        break;
    }
}
$stream->close();
```

The streaming Guzzle transporter is mandatory here; PHP's default buffered client never returns for this stream.